Investment banking, equity research, private equity and wealth management are the four areas of financial-services work that Anthropic says it encounters most often, according to a README it published on GitHub. For workflows in those areas, Anthropic offers reference agents together with skills and data connectors. The project is titled Claude for Financial Services, and its repository is `anthropics/financial-services`.